Homebrew and Go are two install routes for the Anthropic CLI (`ant`), the shell client for the Claude API. The Homebrew route is for macOS. The Go route builds from source and needs Go 1.26.11 or later.

```sh
# macOS with Homebrew
brew install anthropics/tap/ant

# From source (Go 1.26.11+)
go install github.com/anthropics/anthropic-cli/v2/cmd/ant@latest
```